**Fixing a 400 error in an agent loop that insists on a tool**

An agent loop built on an official OpenAI SDK may demand that the model call a tool, or call one particular function. Pointed at Claude through the OpenAI SDK compatibility layer, that demand is refused with status 400 on some Claude models. The field to change is `tool_choice`: replace `"required"` or the named function with `"auto"`.